Getting a Claude Code mod's startup hook to run under `claude plugin test` takes up to three steps in TypeScript. First, supply Claude Code's answer for when the hook forwards the event with `next(e)`: `on('session.start', () => ({ cwd: '/work' }))`. Second, if the hook registers a command through `$.command.register`, answer that call with `on('command.register', () => ({ value: undefined }))`. Both lines are stubs, stand-ins for Claude Code. Last, fire the event through the test's `$` object with `$.session.start`:

```typescript
await $.session.start({ surface: 'terminal', isInteractive: true, cwd: '/work' })
```